**Q: We already keep our claims in a DuckDB file. How does the anthropics/healthcare fraud-detection skill get data in, and can it take ours?**

It can, provided your `.duckdb` file has the canonical tables defined in the skill's `claims-schema.sql`; in that case Claude is told to use it directly.

Otherwise, step 1 of the skill has Claude open with "Where do your adjudicated claims live?" and follow the skill's `LOAD-CLAIMS.md`, which leads from not knowing the answer to a populated `$CLAUDE_HEALTHCARE_DATA/fraud-detection/data-cache/corpus.duckdb`. With claims in hand, Claude drafts a brief covering the corpusDb path, the quarter and the line of business, then confirms the scope.